"Let Claude suggest improvements", under Instructions in the Settings of Claude for Outlook (Claude for M365), affects whether Claude proposes writing style changes. If the user turns it off, Claude proposes none. Otherwise, when the user says in chat how drafts should sound, Claude can propose a change to one line of the Writing style field, or to one sentence of a long line. A card shows the new text and the text it replaces, and the change is saved only if the user allows it. Proposing or saving a change does not start a read of sent mail.